An adviser must avoid untrue statements, avoid misleading omissions and disclose conflicts in every client communication, whether or not it is an advertisement. These are the antifraud duties of Section 206, and they reach a client communication even where the Marketing Rule, Rule 206(4)-1, excludes it from the meaning of advertisement. The excluded categories are information in regulatory filings, extemporaneous live oral communications, and most one-to-one communications that carry no hypothetical performance. Anthropic's Claude for Financial Advisors plugin records both points in its SEC compliance checklist, which covers the rules as of July 2026.